**Decision guide: handling a historical source in `k12-lesson-plan-creation`**

Anthropic's `k12-lesson-plan-creation` skill (repository anthropics/k12-teacher-skills) gives Claude rules for each source in a social studies lesson. Content is registered in the `shared` object of `lesson.json`, and documents pull it in with `from_shared`.

**Can the source be reproduced?** If it is pre-1929 or government text, it becomes a `source_card` block under its own key, `shared.source_a` or `shared.source_b`, carrying title, author, date, origin and a public-domain excerpt sized to the analysis. If it is an image, political cartoon, photograph or copyrighted text, the lesson plan names it with title, citation and where to find it, and the student page does not represent it.

**Is the excerpt verbatim?** An excerpt that paraphrases or composites period language, instead of quoting a specific document word for word, must say so on the card. Claude sets `origin` to:

```
"adapted from <publication>, <year>"
```

Such a card cites the collection, not a page number. A page-precise citation like "p. 254" is reserved for text quoted verbatim from that page. Every quotation is attributed to the document it actually comes from.

**Where does the reason for choosing it go?** The single "Why this source" sentence goes under a teacher-only key, for example `shared.source_a_rationale`, so students never see it rendered. The source-pairing rationale, the Background-Knowledge Builder and the "Why chosen / Where to find it" notes also stay in the `lesson_plan` document.

**Were any sources registered?** If so, Claude adds a `source_packet` document with one `from_shared` per source and a one-line "Read these with the worksheet" note. It joins `lesson_plan`, `observation_template` and `student_materials`, the last of which is always emitted because these inquiry lessons always have written analysis questions. The worksheet opens with "See your Source Packet for Source A and Source B."